The lbo-model skill in the model-builder plugin of Anthropic's financial-services GitHub repository tells Claude to stop and verify with the user after each major part of an LBO (Leveraged Buyout) model. After Sources & Uses it shows the balanced table and confirms the plug (balancing figure). After Operating Model/Projections it shows the projected P&L and confirms growth rates and margins. After the Debt Schedule it shows beginning/ending balances and interest and confirms the waterfall logic. After Returns it shows the cash flow series and IRR/MOIC outputs, confirming signs and ranges. Each of those four needs sign-off. After Sensitivity Tables it shows each cell varies and confirms the base case lands where expected.